Configuring a Zoom App takes five values, each held in an environment variable named by the Zoom plugin's zoom-apps-sdk skill. The client ID and client secret, found under App Credentials in Zoom Marketplace, go in `ZOOM_APP_CLIENT_ID` and `ZOOM_APP_CLIENT_SECRET`. The server's URL followed by `/auth` serves as the OAuth redirect and goes in `ZOOM_APP_REDIRECT_URI`. Cookie signing uses a random string that the developer generates and stores in `SESSION_SECRET`. Either `https://zoom.us` or `https://zoomgov.com` is set as `ZOOM_HOST`.